**Leftover environment variables can displace your token**

Your shell may still export credentials from other Claude Platform work. Some of those variables override the access token needed to read the flagged messages in a Safety Case (Safety Cases API, beta). Clear `ANTHROPIC_AUTH_TOKEN`, `ANTHROPIC_API_KEY`, and every other overriding variable first. The CLI and the SDK then find the `flagged_messages:read` token themselves, in your CLI sign-in or your Workload Identity Federation settings, so the Python client is created with empty parentheses:

```python
client = anthropic.Anthropic()
item = client.beta.compliance.review.items.retrieve("msg_01XFDUDYJgAACzvnptvVoYEL")
```